Hiro is load testing a tutoring app built on the Claude API. He left every throughput field for his project empty in the Claude Console, expecting no cap, yet his requests are still being limited.

His project lives in a Workspace, a space within a Console organization that separates API resources by use case, and an unset Workspace rate limit does not mean unlimited traffic. Anthropic always evaluates all applicable limiters, at both the Workspace level and the Organization level, for every request. When the Workspace limits are unset, the Organization limits still apply.

The same rule holds if Hiro does fill in Workspace limits on the Rate limits page at platform.claude.com/usage/limits. Each request is then checked against the Workspace limits and the Organization limits, not against the Workspace limits alone.